# How to keep sandboxes running through a Kubernetes upgrade to 0.20.0

A Kubernetes deployment of self-hosted Claude Managed Agents has a server values file and one or more sandbox values files, such as `cma-values.yaml`. This procedure suits a cluster on 0.16.0 or earlier that uses the egress gateway and preloads images on its nodes. A cluster on 0.17.0 needs only steps 1 and 2.

1. **Clear IPv6 entries from `egress.gateway.internalCIDRs`.** The chart refuses them. Then confirm that the egress gateway can reach the Kubernetes API, DNS, and your server without that list.
2. **Give the egress gateway `1Gi` of memory.** Set the limit yourself if you pass `--reuse-values` or if your sandbox values file holds a lower figure. A gateway with less can run out of memory and cut off your sandboxes.
3. **Use the preloaded images.** Set `image.pullPolicy` to `IfNotPresent` in every sandbox values file. If you don't, sandboxes don't start.
4. **Run the startup checks yourself.** This step applies when `egress.mode` is `closed` or `gateway`. Close every open route that the checks find. A sandbox doesn't start if it can reach the internet over IPv6, or if it can reach node-level DNS such as NodeLocal DNSCache.

After steps 2 and 3, a sandbox values file contains these values:

```yaml
release: 0.20.0
image:
  pullPolicy: IfNotPresent
egress:
  gateway:
    resources:
      limits:
        memory: 1Gi
```

The top-level `release` value belongs in every copied values file, because `helm upgrade` fails without it.

IPv6 comes up in two steps for separate reasons. Step 1 removes entries that the chart won't accept, while step 4 closes a network path that keeps sandboxes from starting. Finishing one doesn't take care of the other.